Preserved thinking may not survive server-side fallback, the Claude API beta that retries a refused request on another model. The fallback model answers without the thinking blocks that it can't read. The thinking type `between_tools` has rules of its own. It isn't allowed in the `thinking` of a `fallbacks` entry. When a Claude Sonnet 5.5 request with `between_tools` falls back to Claude Sonnet 5, no thinking text is returned, because the attempt runs with this setting:

```json
{ "thinking": { "type": "disabled" } }
```